**Authentication requirement for dictation in Claude for M365**

Dictation in Claude for M365 lets users speak prompts in the desktop versions of Excel, PowerPoint, Word, and Outlook, and it is available only to organizations that use direct Claude authentication. It is not supported when Claude for M365 connects through a third-party platform. Examples of such platforms are Amazon Bedrock, Google Cloud Vertex AI, Microsoft Foundry, and an LLM gateway.